**The one-line caching switch in the Claude API chooses the block for me. Can I choose it myself?**

Yes, through manual cache control. The top-level `cache_control` field on `client.messages.create` gives you automatic caching, which always targets the last cacheable block in the request. When you want fine-grained control, attach `cache_control` to the specific content block you care about instead of setting it at the top level.

With the TypeScript SDK, marking the system prompt by hand looks like this:

```typescript
const response = await client.messages.create({
  model: "claude-opus-5-6",
  max_tokens: 16000,
  system: [
    {
      type: "text",
      text: "You are an expert on this large document...",
      cache_control: { type: "ephemeral" },
    },
  ],
  messages: [{ role: "user", content: "Summarize the key points" }],
});
```

Automatic caching remains the recommended option, so use the manual form when the placement matters to you.